When a director holds a material interest in an action the board is approving by written consent, whether that director can sign depends on state law and on the nature of the conflict. Signing may remain possible, yet the conflict should be disclosed in the consent and confirmed by the user. This is the position taken by the written-consent skill in the corporate-legal plugin of Anthropic's claude-for-legal repository, which instructs Claude to raise a flag whenever intake reveals such an interest.